**"Write for the reader" sounds vague to me. What does Anthropic's Engineering plugin mean by it, and by its rule about what to put first?**

Both are principles in the `documentation` skill of the Engineering plugin, found in Anthropic's knowledge-work-plugins repository. The skill turns "Write for the reader" into a question the writer should ask: "Who is reading this and what do they need?" The second principle, "Start with the most useful information", is explained as "Don't bury the lede", the lede being the main point of a piece of writing. These two are the first and second of the skill's five principles.